Ordering matters when hardening a harness for preserved thinking on the Claude API, where Claude Fable 5.2 and similar models drop or reject thinking blocks after an edit to earlier history. Fixes go in first, each separately. The captured conversations are then replayed, and no fixed cause may produce a new dropped block. Only after that result, and after explicit approval, comes the closing change, kept apart from the fixes: setting the production value of `prefix_mismatch_behavior`.